**Q: MCP tunnels, TypeScript SDK: where do I get the relay token, and can I set `transport` on a Tunnel?**

The relay `token` comes back in the response to creating a tunnel. Version 0.130.0 (2026-09-30) of the Anthropic TypeScript SDK updated the MCP (Model Context Protocol) tunnels beta to return it there. It is a one-time token, so capture it from the create response.

You can't set `transport`. Version 0.130.0 added it to Tunnel as a read-only object, so your code can read it but not write it. Both changes were made to MCP tunnels as a beta feature.